**`NonNullableUsage` means nothing can be null, so I can drop all my null checks in the TypeScript Agent SDK, right?**

Keep one of them. `NonNullableUsage` takes `Usage`, the token usage statistics type, and strips `null` from every nullable field apart from `fallback_credit`. That field keeps its original type and may still be `null`:

```typescript
type NonNullableUsage = {
  [K in keyof Usage]: K extends "fallback_credit"
    ? Usage[K]
    : NonNullable<Usage[K]>;
};
```

The field may also not exist in your project. Whether `Usage` includes `fallback_credit` depends on the version of `@anthropic-ai/sdk` you have installed, because that package added it in 0.115.0. If your types don't show the field, check that dependency's version.